**Someone put "Mythos 5.1 shuts off September 1, 2027" on our team calendar. Is that a firm end date?**

That entry overstates it. Anthropic's commitment is that Claude Mythos 5.1 will be retired not sooner than September 1, 2027. The date is the earliest point at which retirement can happen, so "earliest possible retirement" is the accurate calendar label.

It falls one year after the release, which took place on September 1, 2026. The model's lifecycle status is "Active (verification required)": it is active, and it is available only to organizations verified through Anthropic's verification programs. If your team is planning ahead, Claude Mythos 5.2 is the current Mythos model.